**Troubleshooting: the replay raised no failures, so is the harness safe?**

**Symptom.** You replayed captured conversations against a Claude API model with preserved thinking, such as Claude Fable 5.1 or Claude Haiku 5.5, and nothing failed. On these models a `thinking` block's `signature` binds it to the `system` prompt, `tools` and messages that preceded it, and the prefix check compares that record with what you send back. A quiet run has several possible explanations.

**Was `prefix_mismatch_behavior` left out?** Its default is not uniform across models or surfaces. With no value in the request, the API may record the check without applying it. Send `"error"` or `"drop_block"` explicitly under the header and replay.

**Did the sample send thinking back?** Zero drops say little if few turns replayed a `thinking` block. The verdict "no changes needed" rests on two findings at once: most turns in the slice replayed thinking, and nothing was dropped. If both hold, report that result plainly.

**Was this a re-run after fixes?** Then look at each repaired cause separately. The slice must show zero new drops for every one of them before the production value of `prefix_mismatch_behavior` is applied. That value ships as a separate diff, the final one of the migration, with explicit approval, and it cannot be `"error"` while a measured cause is still unfixed.

**Keeping it clean.** Add a CI job that replays one multi-turn capture for each traffic class with `"error"`. From then on, code that introduces a new edit to already-sent content breaks the build.